**Re-authenticating in Claude Code and repeating setup**

A user who wants to end the current login and sign in to Claude Code again should expect more than a fresh login screen. Logging out clears the state recorded by first-launch setup, so the following `claude` run repeats setup along with login. The command that logs out is entered at the Claude Code prompt:

```text
/logout
```